Mode 5 of the internal-investigation skill, part of the employment-legal plugin in Anthropic's claude-for-legal GitHub repository, drafts a summary of an internal investigation for a particular audience. It starts when the user asks "draft a summary for [audience]" or runs this command:

```
/employment-legal:investigation-summary
```

The skill then tells Claude to ask two things: who the audience is, and what decision or action the summary supports.